A developer's login token for a self-hosted Claude Managed Agents server can be sent to the Claude API by Claude Code, depending on which `ant` CLI profile is the default. The precaution applies to anyone who logs in to the server from a terminal and uses Claude Code too. Such a developer checks the default profile and confirms that it is not `cma-server`, the profile that terminal login creates.